Resource names at a climbing gym membership app come from a template: company, team, purpose, environment and a trailing separator. For the new S3 bucket it produced a 70-character string ending in a hyphen.

That string can't be the `provider_config.bucket_name` of an External Storage, the Admin API's record of a bucket for customer-owned storage in Enterprise Frontier Safeguards (EFS, in beta). It breaks two of the rules for an Amazon S3 name:

- The length is 3 to 63 characters.
- Only lowercase letters, digits and hyphens appear, and dots are excluded.
- The first and last characters are each a letter or digit.
- The name is globally unique.

A name shaped like `acme-claude-retention` fits the format. One more condition applies when the setup file from the Claude Console is what creates the bucket: pick a name that isn't already used by a bucket you own.